An extra round of back-and-forth questions can be avoided when a person contacts Anthropic support for a colleague who is having trouble with Claude or the Console. The reporter gathers the colleague's work email address, notes when the problem began, and collects whatever screenshots or error messages exist. All of it belongs in the opening message of the support conversation.